**We plan to switch the Compliance API off for a while. Will the job that reads our Claude Enterprise plugins keep running?**

That depends on the key. While the Compliance API is off, a Plugins API `GET` request returns `400` when the key has `read:compliance_org_data` but neither `read:plugins` nor `read:org_audit`. That scope grants plugin reads only while the Compliance API is on, so check whether the job's key also carries one of the other two read scopes.

A second case behaves differently. If the key has no organization of its own, it gets `404` rather than `400`, and it gets that status on every request for as long as the Compliance API stays off.